One GitHub token does not cover the whole pull request workflow in Claude Managed Agents. Pushing a branch via `bash` goes through an Anthropic-side git proxy, which injects the repository clone token after the request leaves the sandbox. Opening the pull request uses the GitHub MCP server, which authenticates with an OAuth credential stored in a vault. In the Python SDK's `client.beta.sessions.create`, the clone token is the `authorization_token` field of the `github_repository` resource, and the vault is passed as `vault_ids=[vault_id]`. Supplying the first of these does not authenticate MCP calls.